**Keys and short-lived tokens on Claude Platform, and which one wins**

Credentials for calling Claude fall into two groups. One is the API key, a secret that you create yourself and include with each request. Claude Platform has two kinds, named after their main jobs: the Developer API key and the Admin API key. Only the first can call Claude.

The other group gives code a short-lived access token for one workspace, with no key to copy or rotate:

- **CLI sign-in:** `ant auth login` on your own computer.
- **Workload Identity Federation (WIF):** code in CI, on a server, or in a cluster that has an identity provider, a service that issues signed tokens identifying workloads.
- **App Attest:** an iOS or macOS app that you register and that then calls Claude from the device itself.

A machine can have a key and a sign-in at once. Suppose a developer exported `ANTHROPIC_API_KEY` in a shell profile months ago and signs in with `ant auth login` today. The SDK and the `ant` CLI pick the variable. While it is set, they look for neither the CLI sign-in nor WIF. If the developer's code hands a credential to the SDK directly, that credential comes ahead of the variable.

Leaving the key behind takes two steps. First unset the variable everywhere the code runs, which for this developer includes deleting the line from the shell profile. Then ask the CLI which credential it now uses:

```bash
unset ANTHROPIC_API_KEY
ant auth status
```